**There's a pod I don't trust from before the pause, on our self-hosted Claude Managed Agents server. Can I unpause first to restore service and investigate the pod afterward?**

Reverse the order. A sandbox, which is the container or pod where a session's work runs, can regain Git access and gateway access if it is still running when the agent is unpaused. A pod that looks harmless during the pause could therefore reach your repositories and send traffic through the egress gateway again.

Check which containers or pods are still up, because a sandbox can outlast the `paused` status, for instance when its worker lost contact with the server. Stop each one that you suspect, and only then send the unpause request.